**I set PR Steward to Off, so why does auto-fix still fail on my open pull request?**

*PR Steward had been watching my GitHub pull request since yesterday. I switched my personal option to Off, asked for auto-fix at claude.ai/code, and still got `PR Steward is already watching this PR.` Did the setting not save?*

That result is expected even when the setting saved correctly. Your own PR Steward option, set to **Off**, takes care of later pull requests across all repositories. A pull request that PR Steward is already watching needs a second step: stop PR Steward on that pull request too. While PR Steward keeps watching it, asking for auto-fix, the Claude Code cloud session feature, fails.